**Q: I'm new to the TypeScript Agent SDK. What do I actually pass to `query()`?**

You pass a single object with two fields. In `@anthropic-ai/claude-agent-sdk`, the `prompt` field is required and accepts either a plain `string` or an `AsyncIterable<SDKUserMessage>`, which is the form you use for streaming mode. The `options` field is an optional configuration object of type `Options`, so you can omit it entirely.

```typescript
function query({
  prompt,
  options
}: {
  prompt: string | AsyncIterable<SDKUserMessage>;
  options?: Options;
}): Query;
```

A minimal call with a string prompt looks like this:

```typescript
import { query } from "@anthropic-ai/claude-agent-sdk";

for await (const message of query({ prompt: "Hello" })) {
  console.log(message);
}
```